`organization_id` is listed as an optional query parameter on Get Plugin (`GET /v1/organizations/plugins/{plugin_id}`), the Claude API endpoint that retrieves a Plugin by ID for Claude Enterprise organizations. One case makes it mandatory: a key that has no organization of its own must always pass it. The parameter identifies the organization to read, and it takes either the organization's UUID or its `org_`-prefixed ID.